An MCP Member, an established and active contributor to the Model Context Protocol project, has three duties. Members respond to the issues and pull requests assigned to them, help onboard new contributors when they can, and follow the Code of Conduct. The roster of Members consists of the member lists in the `modelcontextprotocol/access` repository on GitHub, and the project publishes no separate list.